**One question settles where the agent runs**

Must this agent's tools execute on infrastructure that you control? For Claude Managed Agents (beta), that question decides which sandbox is recommended. A "no" points to the cloud sandbox, the recommendation for every case without such a requirement, and Anthropic then secures the sandbox. A "yes" points to a self-hosted sandbox, where isolation and hardening become your job.